A security analyst wants a record of which connections each agent sandbox was allowed or denied. She expected to read it from a structured log file, but on her installation that file never shows up.

The openshell-policy reference in anthropics/claude-quickstarts met the same gap. It found that NVIDIA OpenShell 0.1.2, under the docker driver, wrote no OCSF JSON file, the structured audit trail that OpenShell's docs describe, even with export enabled. The reference therefore collects evidence another way: its command

```
agentpolicy collect-audit
```

takes evidence from the gateway's log stream instead. The cost, as the project's ISSUES.md puts it, is no structured audit trail, with evidence parsed from text. This is listed as an interim workaround that can go once OpenShell fixes the issue upstream.